Which folders actually have to go into the container? Mateo, a graduate student packaging his lab's literature-search agent, has been copying his whole project directory into the image and wants a leaner list.

The `research-agent` Dockerfile from the Claude Cookbook notebook "Hosting your agent" gives him a model to follow for a Python Claude Agent SDK agent. After Node.js and Claude Code are installed and the working directory is set to `/app`, it installs the Python dependencies, copies the agent code, the `utils/` folder and three hosting files, and finishes by making the entrypoint script executable and creating an empty `hosting/__init__.py`:

```dockerfile
COPY hosting/requirements.txt ./hosting/requirements.txt
RUN pip install --no-cache-dir -r hosting/requirements.txt
COPY research_agent/ ./research_agent/
COPY utils/ ./utils/
COPY hosting/server.py hosting/run_once.py hosting/entrypoint.sh ./hosting/
RUN chmod +x hosting/entrypoint.sh && touch hosting/__init__.py
```

Of those files, `server.py` is the FastAPI app for ongoing conversations, and `run_once.py` handles a single prompt and exits.